**Q: How would I break down "photo of a metal part in, 3D model out" into steps for Claude?**

An "Image to CAD" app, which turns an image of a metal part into a STEP file (an industry standard for 3D models), can run as a four-step workflow, meaning a predetermined sequence of steps built around calls to Claude:

1. Feed the image to Claude and ask for a detailed description of the object.
2. Ask Claude to model the object with the CadQuery library, working from that description.
3. Create a rendering of the 3D model.
4. Ask Claude to grade the rendering against the original image.

If the grading step finds issues, fix them and repeat.